**What effort level do you recommend for Claude Fable 5.1, and does it affect how I set `max_tokens`?**

Use `high` first, which is also what Claude Fable 5.1 runs at by default. Effort controls how many tokens the model spends, and this model accepts every level: `low`, `medium`, `high`, `xhigh` and `max`.

Go up to `xhigh` or `max` for the agentic and coding jobs where capability matters most. Routine or latency-sensitive work can move down to `medium` or `low`, after your evals confirm that quality doesn't slip.

Your `max_tokens` value does need attention. It is a hard cap on everything the model outputs, thinking and response text combined, so make it large whenever effort is `high` or above.